# Design note: redirect URIs for Microsoft Entra ID with Claude Desktop on 3P

**Context.** We deploy Claude Desktop on 3P with Google Cloud's Agent Platform (formerly Vertex AI) and use in-app Workforce Identity sign-in, so staff authenticate with Entra ID. We manage the configuration from the Enterprise Admin Console. This note records what we register on the app's native OAuth client in Entra ID.

**Decision 1: no fixed port.** We register `http://127.0.0.1/callback` and leave the `redirectPort` field of `inferenceVertexWorkforceOidc` unset. Entra ID, under its **Mobile and desktop applications** platform, supports the RFC 8252 native-app pattern, which permits a loopback redirect URI on any port. The operating system can therefore choose the port at each sign-in.

**Decision 2: the host is `127.0.0.1`.** That address is the app's default, and most identity providers treat it as distinct from `localhost`. The `redirectHost` field exists for a provider that accepts only `localhost` in a registered URI. Such a deployment would set the field to `localhost` and register `http://localhost/callback`, or `http://localhost:<port>/callback` when `redirectPort` is also set. We leave the default in place.

**Decision 3: a second URI for Claude Code.** Our developers sign in to the organization from Claude Code in the terminal. Combined with management from the Enterprise Admin Console, this means a second redirect URI must be added before they use Claude Code 2.1.345 or later.

**Alternative considered.** With Entra ID on Windows and macOS, setting `inferenceVertexWorkforceAuthFlow` to `broker` runs the sign-in through the OS identity broker instead of the system browser. Under `broker`, developers go on using their own Google Cloud credentials in the terminal, and the second URI is needed only if we allow browser sign-in.